# Questions and answers: AWS setup for a Claude apps gateway Bedrock upstream

These answers apply when the Claude apps gateway's `gateway.yaml` has a `provider: bedrock` upstream. The principal is the AWS identity that the gateway uses.

**Which actions let the gateway invoke models?**
The principal needs `bedrock:InvokeModel` and `bedrock:InvokeModelWithResponseStream`.

**Is granting them on the inference profiles enough?**
No. The grant must cover the inference-profile ARNs and the foundation-model ARNs beneath them. For the built-in catalog in US regions, use `arn:aws:bedrock:<region>:<account>:inference-profile/us.anthropic.*` and `arn:aws:bedrock:*::foundation-model/anthropic.*`.

**What does `bedrock:CountTokens` add?**
Granted on the foundation-model ARNs, it lets the gateway count input tokens. Without it, the gateway or Claude Code can send a billed model request to obtain the count.

**Does model access have to be enabled first?**
In commercial regions, Amazon Bedrock enables it by default. Anthropic's use case form is the remaining account-level gate, and it is submitted one time. If no one in your AWS account has done so, choose an Anthropic model from the Model catalog in the Amazon Bedrock console and fill in the form.

**Does `region:` pin every request to that region?**
The field sets the API endpoint region. Cross-region inference profiles route across their geo, which is US, EU, or APAC.

**When is a `models:` block needed?**
Add one, with the right per-upstream IDs, for non-US regions, for AWS GovCloud (US) regions, or for provisioned-throughput ARNs.